**I'm designing a table for flagged messages. What top-level fields does Get Review Item return?**

The Claude API's beta Compliance API endpoint `GET /v1/compliance/review/items/{item_id}` returns a `BetaComplianceReviewItem` object with these fields:

- `type`: always `compliance_review_item`.
- `item_id`: the item's ID, such as `msg_...`.
- `organization_id`: a UUID; for a message, the organization that sent it.
- `created_at`: for a message, when Anthropic received the call.
- `content_expires_at`: the time to read the item by.
- `actor`: who the message is attributed to, or null.
- `details`: what is particular to this kind of item.
- `read_reason`: why the item is readable.
- `user_profile_id`: `uprof_...`, null when none was recorded.
- `workspace_id`: `wrkspc_...`, null when not attributed to a workspace.